The draft-content skill, one of the marketing plugin's skills in Anthropic's anthropics/knowledge-work-plugins repository, asks Claude to use standard press release formatting when a press release is requested. The draft begins with a headline following press release conventions and a dateline and location. Its lead paragraph covers who, what, when, where and why. Supporting quotes are handled by providing placeholder guidance, and there are placeholders for the company boilerplate and the media contact.